# What the user sees while Claude Opus 5.6 works: notes for interface builders

An assistant built on the Messages API has to fill the time between a question and its answer. Four behaviors of Claude Opus 5.6 shape that screen.

**While the model reasons.** A thinking summary is a condensed account of the model's reasoning. Claude Opus 5.6 delivers each one only after that reasoning is over, so a panel that streams summaries has nothing to show in the meantime. Either display progress by other means or swap in thinking titles, a beta feature. Clients that wait for text, and LiteLLM setups, need a longer timeout.

**During a long agentic task.** Claude Opus 5.6 produces its own progress updates. Code from Claude Opus 4.6, 4.5 or 4.1 that forces a status line on a fixed schedule, such as one per three tool calls, should ask for progress updates in the prompt instead.

**After a message sent by tool.** Some products let the model speak through a tool that messages the user. Once the tool result goes back, the next response might contain no `text` block. Render a text bubble only after confirming that the block is present.

**At an unchanged effort setting.** A request without an effort value runs at `medium` on Claude Opus 5.6. The default was `high` on Claude Opus 5, 4.8, 4.7, 4.6 and 4.5 and on Claude Sonnet 5.5 and Sonnet 5. To hold the earlier level, set `output_config.effort` (java, php: `outputConfig.effort`; csharp, go: `OutputConfig.Effort`) to `high`, or try several levels and compare.